Selecting a bucket under both storage settings while creating a workspace means the bucket must already be added and have passed **Test setup**. The **Enterprise Frontier Safeguards** card is chosen at the same time, on the Workspaces page. An own key, if wanted, is created, registered, and attached on the workspace's Data retention page, and a setup check comes last. An unselectable card or bucket, or a creation that never finishes, goes to the Anthropic account team. This is the beta's path on Claude Platform on AWS for Legacy Zero Data Retention (ZDR) organizations.